**Why citation types differ between documents in the Claude Messages API**

The kind of document being cited decides which kind of citation comes back from the Claude Messages API. Support drawn from plain text is reported as `char_location`, support from a content document as `content_block_location`, and support from a PDF as `page_location`. Code that processes responses built on several document types therefore has to handle each form. These objects are delivered next to the generated `text` string, in the `citations` array of a content block whose `type` is `"text"`, and that array may be null.